Adding a request hook to a self-hosted Agent Proxy for Claude Code under systemd means adding lines to the unit while leaving the example unit's restart, stop, and out-of-memory lines in place. Add 15 seconds to the hook's timeout (`SELF_HOSTED_AGENT_PROXY_HOOK_TIMEOUT_SEC`), and if the sum exceeds 30 seconds, raise `TimeoutStopSec` to that sum. Run `sudo systemctl edit agent-proxy` to make the change, and point the proxy at its hooks folder with this line:

```
Environment=SELF_HOSTED_AGENT_PROXY_HOOKS_DIR=/etc/agent-proxy/hooks
```